**Q: I assume the element list that `/claim-chart` starts from is good enough to use as is, whatever state I'm in?**

That assumption is mistaken. The jurisdiction guardrail for civil mode in the `/claim-chart` skill, from the Litigation Counsel plugin in Anthropic's claude-for-legal repository, says the element list is only a baseline. Claude is told always to confirm the controlling pattern instruction or statute. The examples of pattern jury instructions that the skill gives are CACI, NYPJI and a federal circuit pattern charge. Whichever instruction or statute controls must then be recorded on the chart's `_elements` sheet, the spreadsheet tab that documents where the elements came from so that a reader can audit them.